**Huge refactor, many context windows. I worry about a window ending with lots of changes uncommitted. Prompt fix?**

Prompt Claude to complete components efficiently before it moves on, and name the uncommitted-work risk directly. This sample prompt for very long tasks does both:

```text
This is a very long task, so it may be beneficial to plan out your work clearly. It's
encouraged to spend your entire output context working on the task - just make sure you
don't run out of context with significant uncommitted work. Continue working
systematically until you have completed this task.
```

It carries four messages. Claude should plan clearly, and it may use all of its output context. The limit on that freedom is that the context must not run out while significant work is uncommitted. Finally, Claude should keep going systematically until the task is done.